**Availability of the February 20, 2026 Claude Code on desktop updates**

The Claude Code on desktop updates that Anthropic announced on February 20, 2026 were available to all users as of that day. They covered previews of running apps, code review, pull request monitoring with auto-fix and auto-merge, and handing sessions between the command line, desktop, web and mobile. Getting started meant updating Claude Code on desktop or downloading it.